**`claude plugin marketplace list`**

`claude plugin marketplace list` is a Claude Code command that you run in your shell. It prints the source that each plugin marketplace was added from, such as a GitHub repository or a directory. A marketplace is the catalog Claude Code fetches plugins from. Because an installed plugin can execute arbitrary code with your user privileges, this command is the first step in reviewing a plugin before installation.

```bash
claude plugin marketplace list
```